**Troubleshooting: "I use Claude for Government and can't access the prioritized support path"**

**Symptom.** You work at an agency with a Claude for Government deployment and need help from Anthropic Support, but the prioritized route for contacting them is not available to you.

**What to check.** Look at your role first. Anthropic built a specialized process for Claude for Government support requests, intended to get an agency the help it needs while its sensitive information stays secure. Access to that process is limited to two roles:

- Claude for Government Desktop Org Admins
- Claude for Government Tenant Admins

If you hold any other role, being unable to use the prioritized path is expected behavior.

**Resolution.** Ask an Org Admin or a Tenant Admin at your agency to submit the support request on your behalf. Either role can do it. Since the admin is the one who files the request, describe the problem to them clearly enough that they can pass it on to Anthropic Support.

**If the question is about setup or administration.** Some questions may not need a support request. The Claude for Government documentation covers how to set up an agency's deployment and how to manage it, so a question on either topic can be looked up there.